**From four ingredients to one file: the last stage of `/claude-api build-eval`**

An eval for a Claude-powered application combines input examples, a way to run the app on each one, and a way to grade the output. The claude-api skill's `/claude-api build-eval` workflow considers such an eval ready to hand over once its sign-offs are cleared. The user then holds four things: inputs they have reviewed, a grading method they have validated, a script that runs, and a baseline number.

The report rests on a baseline run that covers every case in the input set, on the model the user cares about. An earlier pilot run counts as that baseline only when it happened to include the whole set. A pilot over part of the set does not qualify, so the full set is run before any report is built.

Two Node scripts can turn the results into HTML. Both belong under `shared/evals/report` inside the skill's base directory, which is shown when the skill loads. `build-report.mjs` produces the full viewer, and `build-report-lite.mjs` is the fallback for when the full builder isn't on disk. Each accepts the flow directory as its argument:

```bash
R="<base directory>/shared/evals/report"
B="$R/build-report.mjs"; [ -f "$B" ] || B="$R/build-report-lite.mjs"
node "$B" .claude/hillclimb/<flow>/
```

The file to read afterwards is `.claude/hillclimb/<flow>/report.html`. The raw `results.jsonl` is an implementation detail and is not where per-case results are meant to be read. At this stage the baseline is often the only variant on disk, and the report then acts as a pure eval viewer: a table with a row per case, and transcripts reached by clicking through. The lite report provides those transcripts as links to the trace files.